Before letting autonomous agents change production code, a director of platform engineering wants answers to three questions: can work be made subject to sign-off, can the company set rules for the agents, and will there be a record of what happened? Factory, an autonomous software engineering platform powered by Claude and sold through the Claude Marketplace, names three mechanisms under the heading "Maintain control" in its listing: approvals, policies and audit trails. Each corresponds to one of the director's questions, with approvals for sign-off, policies for rules and audit trails for the record. These controls fit the way Factory describes its purpose, which is helping enterprises build and operate production software through "governed autonomous engineering."